**Why a long build gets cut off in Code Mode**

*I'm new to Code Mode in Claude Code. Claude kicked off my test suite, went silent, and then the run died partway. Is there a time limit, and does sitting on a permission prompt eat into it?*

There is. In Code Mode (experimental; Claude writes JavaScript that makes the tool calls), Claude either waits for long code or lets it run in the background. When it waits, you get no answer until the code is done, and the code is stopped after ten minutes.

As for prompts: in Manual and `acceptEdits` modes, the time you spend at a tool's permission prompt is excluded from those ten minutes. On versions before v2.1.328, that time was included.